A science magazine's editor wants background briefs on dozens of topics, prepared in bulk at half price. The Go developer reuses the struct from the existing one-off calls as the body of each bulk item, and the compiler rejects the type.

In the Go SDK, a Message Batches API request has its own body type. The `Params` field of each request takes an `anthropic.MessageBatchNewParamsRequestParams`, and an `anthropic.MessageNewParams` can't stand in for it. Most fields are the same, so the rewrite is small:

```go
req := anthropic.MessageBatchNewParamsRequest{
    CustomID: "brief-climate",
    Params: anthropic.MessageBatchNewParamsRequestParams{
        Model:     "claude-opus-5-6",
        MaxTokens: 16000,
        Messages: []anthropic.MessageParam{
            anthropic.NewUserMessage(anthropic.NewTextBlock("Summarize climate change impacts")),
        },
    },
}
```

The messages keep their usual type, `anthropic.MessageParam`. While porting, the developer also drops settings that a batch request can't carry: `stream`, `speed`, `fallbacks` and `max_tokens: 0`.